**Getting a batch to report rewritten history**

A developer submits agent transcripts through Claude's Message Batches API after re-rendering their system prompts, and expects failures because replayed thinking no longer matches its conversation. None arrive. While the preserved-thinking field is unset, the batch drops the mismatched thinking blocks or, on some models, can pass them along, and it returns no diagnosis header naming the cause. Items fail on this check only when the field is explicitly given the value `"error"`.